A contract data engineer, Yusuf, tends to work in long bursts and keeps getting paused partway through an afternoon. He wants to know which individual Claude plan would interrupt him least when he uses Claude Code.

The limits differ by plan:

- **Pro:** a five-hour session limit and a weekly limit.
- **Max:** a five-hour session limit, a weekly limit, and a separate weekly limit for Fable.
- **Ultra:** a weekly limit and a separate weekly limit for Fable. Verified Ultra accounts don't have a five-hour session limit.

If the five-hour session limit is what stops Yusuf, a verified Ultra account is the option without it, since both Pro and Max have one. The exemption applies to verified accounts, and Ultra still has both weekly limits. All of these limits are shared across Claude and Claude Code.